**The claude-tag-plugins pull request process**

The pull request process for anthropics/claude-tag-plugins, which holds plugins that connect @claude to SaaS services, has four steps:

1. Fork the repo and create a branch from `main`.
2. Make the changes following the contributing guidelines.
3. Open a pull request against `main` with a clear description of what changed and why.
4. Sign the Contributor License Agreement (CLA) when the bot prompts, which applies to first-time contributors only.